Diego, a backend engineer at a software reseller, wants his own application to decide the code that an agent types to join a customer's browser session, instead of accepting a six-digit number from Zoom.

The Zoom Cobrowse SDK supports this as Bring Your Own PIN (BYOP). The app generates a custom code of 1-10 characters, letters and numbers, which replaces the auto-generated PIN. Two changes are required. First, the payload of the JSON Web Token (JWT) used for authentication must enable it:

```json
{
  "enable_byop": 1,
  ...
}
```

Second, the custom PIN is passed when the session starts, alongside the token:

```javascript
session.start({
  customPinCode: 'MYPIN123',
  sdkToken: token
});
```

The agent then enters that custom PIN to connect. Setting `enable_byop` to `0` or omitting it leaves BYOP off.